Apps using Sign in with Claude (beta) with only sign-in scopes should keep just the newest refresh token for each user. Older tokens end whenever the user signs in again and approves offline access, which lets the app retain access. In that case the user's existing link to the app, the sign-in connection, adopts the new scopes under the same ID. If the repeat sign-in lacks offline access, the connection and its tokens stay as they were.